**24% fewer input tokens on agentic search benchmarks**

A reduction of 24% in input tokens on agentic search benchmarks, together with a higher score, is the result documented for one Claude API feature. The saving comes from where the tool calls run. Consider a lookup that feeds a second lookup, whose output is then narrowed to a few records: code performs the whole chain, and Claude sees just the narrowed records. The feature is programmatic tool calling, and it fits when the steps in between are of no use to the model.